Worried about accidental file access, a developer of a piano-lesson scheduling tool switched off her agent's file-reading tool. Afterward the agent stopped following the procedures stored in the team's mounted GitHub repository, although the files were untouched.

The cause lies in how Claude Managed Agents (beta) delivers repository skills, the instruction folders at `.claude/skills/<skill-name>/SKILL.md`. For every skill discovered at session start, the agent gets three things: the name, the description, and the path in the sandbox. When a task matches a skill, the agent reads its `SKILL.md`, along with any scripts and resources shipped in the skill.

Discovery depends on the `read` tool in the agent toolset, which is on by default. With `read` disabled, an agent loads no repository skills. She has to leave `read` enabled and start a new session.